Owen has inherited an older Model Context Protocol (MCP) server for a veterinary clinic's scheduling system. Every argument is marked optional, and the either-or checks live in handler code. He wonders why the previous developer never put those rules in the schemas.

The older MCP rules explain it. Before proposal SEP-2106 (created 2026-01-06), a tool's `inputSchema`, which describes its arguments, allowed only the `type`, `properties` and `required` fields. That ruled out composition keywords such as `anyOf`, `oneOf` and `allOf`. The result schema, `outputSchema`, was likewise restricted to `type: "object"` with only `properties` and `required`.

SEP-2106, now Final, loosens both: `inputSchema` keeps `type: "object"` but accepts additional JSON Schema 2020-12 keywords, and `outputSchema` accepts any valid schema. Owen can move the either-or rules into `oneOf`, after checking the current MCP specification and changelog for the authoritative requirements.